**The Spring AI `@ToolParam` annotation**

`@ToolParam` describes an individual parameter of a tool method in a Spring AI Java Model Context Protocol (MCP) server. It sits in front of the parameter, inside a method already annotated with `@Tool`, and takes a `description`. The weather server applies it to the `state` argument of `getAlerts`:

```java
@Tool(description = "Get weather alerts for a US state")
public String getAlerts(
    @ToolParam(description = "Two-letter US state code (e.g. CA, NY)") String state
) {
    // Returns active alerts
}
```